**Message sequence of one quiet-agent step**

The quiet-agent reminder pattern (beta, Claude API) builds each step's messages in a fixed sequence: Claude's complete `response.content` as an assistant message, the `tool_result` blocks as a user message, and finally the turn-scoped system reminder if one is due. A `stop_reason` other than `"tool_use"` ends the loop once the assistant message is saved, with nothing further appended. In Anthropic's Python example, where `results` holds the tool results:

```python
messages.append({"role": "assistant", "content": response.content})
# ... build results from the tool_use blocks ...
if response.stop_reason != "tool_use":
    break
messages.append({"role": "user", "content": results})
# the system reminder, if due, is appended next
```